If tool arguments show up all at once at the end of a streamed Claude API tool call, the cause is the default buffering: the API holds back each tool-input parameter and releases `input_json_delta` in a single burst. The remedy is eager input streaming, enabled tool by tool with `eager_input_streaming`. A TypeScript project on `@anthropic-ai/sdk` older than 0.136.0 adds it by spreading, as in `{ ...betaZodTool({...}), eager_input_streaming: true }`. From 0.136.0 onward it sits among the options of the beta `betaZodTool` helper:

```typescript
const getWeather = betaZodTool({
  name: "get_weather",
  description: "Get current weather for a location",
  inputSchema: z.object({ location: z.string() }),
  run: async ({ location }) => `72°F and sunny in ${location}`,
  eager_input_streaming: true,
});
```